A radio observatory named its install `scope-link` and syncs it with Argo CD. A developer pastes in a troubleshooting command for the stack that connects Claude to observation logs, and it targets a name that the cluster doesn't have.

Troubleshooting commands for a Claude Enterprise MCP tunnel on Helm assume `values.yaml` and the name `mcp-tunnel`, unless a step says otherwise. An install with another install name uses its own name in each step and command, including those on linked pages. The `-n mcp-tunnel` in this command therefore becomes `-n scope-link`:

```bash
kubectl -n mcp-tunnel describe pod <pod>
```

Not running Helm directly isn't an obstacle. Installs managed by Argo CD or `kubectl apply`, including Kustomize, follow the Helm instructions wherever their tool has none of its own.